Closed-job cost entered the claude-for-manufacturing consolidated dataset at contract version 6, for cases where the ERP holds it. The added fields, every one nullable, are `actual_material_cost`, `actual_labor_cost`, `actual_burden_cost`, `actual_subcontract_cost` (each paired with `currency`), `qty_completed`, `closed_date` and `revision`. One version earlier, version 5 added the link to the sales order a job is built for, `sales_order` / `sales_order_verbatim`, which stays null if no link exists in the input. These columns sit beside part, qty ordered, due date and status on the `production_work_orders` tab.